**CONNECTORS.md and connected tools in the productivity plugin**

`CONNECTORS.md` is a file in Anthropic's productivity plugin that lists alternative tools in each connector category. It is also the place to look when a placeholder is unfamiliar or when a user needs to check which tools are connected. The plugin's README recommends connecting communication and project management tools for the best experience, and notes that without them, tasks and memory are managed manually.